`vault_id` and `credential_id` are the two path parameters of Archive a Credential, a beta endpoint of the Claude API. Both are strings. `vault_id` is the identifier of the vault that contains the credential, and `credential_id` is the unique identifier of the credential to archive. Each one fills its own slot in the URL of the `POST` request:

```
POST /v1/vaults/{vault_id}/credentials/{credential_id}/archive
```